**Glossary: terms that appear with Claude citations**

**Citations.** A Claude Platform feature for answering questions about documents. A request sets `"citations": {"enabled": True}` (Python syntax) on a `document` content block, and the response returns the exact passages that support each claim.

**Messages API.** The API that carries citation requests, and the only API listed as offering the feature. Its status for citations is Available, for all models.

**Managed Agents.** A separate Claude Platform offering. Citations are marked Not available there, so a cited answer has to be requested through the Messages API.

**`/v1/messages`.** The endpoint to which the data handling statuses of citations apply. The list of applicable endpoints holds this one entry and no other, and it serves both statuses defined below.

**Zero data retention (ZDR).** One of two data handling items reported for citations. The feature is ZDR-eligible, which means that a ZDR requirement does not rule citations out. The eligibility carries a qualification: restrictions apply to Covered Models.

**Covered Models.** The group of models named in that qualification. Any statement that citations are eligible for ZDR is incomplete unless it mentions the restrictions on these models.

**HIPAA.** The second data handling item. For citations its status is the single word Eligible, with no qualifier attached.

**How the two statuses compare.** Both begin with Eligible, and both refer to `/v1/messages`. They diverge at exactly one point: the note about Covered Models accompanies zero data retention and does not accompany HIPAA.